**The tunnel stack as certificate generator**

The tunnel stack, the MCP tunnel software running in your network, creates the CA (certificate authority) and the server certificate locally when programmatic access is on. Only the CA's public certificate is registered with Anthropic, and the private key never leaves your environment. Two duties stay with you: securing the private keys and renewing the server certificate before it expires. MCP tunnels on Claude Platform are in research preview.